**When following instructions lowers the score**

An eval of a Claude application can punish a model for doing what it was told. An answer of exactly X satisfies a prompt that says "at least X", yet fails if the scoring function demands strictly more. Similarly, a requested explanation earns nothing when scoring looks at the final number alone. Whether scoring uses exact match, unit tests, end-state checks or an LLM judge, compare its criteria with the prompt's wording. The property being verified is prompt-grader agreement.